**How to Set Up and Start Using the Asana Plugin in Claude Code**

These steps take the Asana plugin from installation to a first request in Claude Code.

**1. Install the plugin.** It is listed as Asana in the Claude plugin marketplace.

**2. Run the setup command.** Installing is not the last step, because the plugin requires a one-time setup of your own Asana OAuth app. After installing, run:

```
/asana-setup
```

**3. Connect your Asana account.** The integration uses OAuth authentication with your Asana account for secure access to your workspace data. OAuth is a standard by which an account holder authorizes an application to access an account.

**4. Make requests in ordinary language.** With the account connected, you interact with your workspace by describing what you want. The marketplace listing suggests four prompts to try:

- "Find all my incomplete tasks due this week"
- "Create a new task in the Marketing project assigned to me"
- "List all sections in the Product Launch project"
- "Show me the status of the Q2 Planning project"

Three of these prompts retrieve information, and one, the Marketing prompt, adds a task to the workspace. Marketing, Product Launch and Q2 Planning are example project names, so substitute projects from your own workspace. The OAuth app setup in step 2 is done one time, and the prompts in step 4 come after the account has been connected.